**The Claude GitHub App**

The Claude GitHub App is the GitHub identity under which Claude Tag acts. Claude Tag is used by addressing `@Claude` in Slack, and anything it opens on GitHub is authored by this app. Because Claude opens pull requests under its own identity, they appear in the team's review queue like any other pull request. A pull request made for a bug fix also links back to the Slack thread it came from.